**Q: For a budget estimate, how many output tokens should I pencil in per advisor call?**

Plan on 400 to 700 tokens of text in a typical call to the Claude API's advisor tool (beta), or 1,400 to 1,800 tokens in total once the advisor's thinking is counted. These are typical ranges, not limits.

The figure stays modest because of the division of labor. The advisor, a higher-intelligence model such as `claude-opus-5-6`, supplies a plan or course correction. The executor, the faster and lower-cost model handling your request, writes the full final output at its lower rate. For a coding agent, the advisor outlines an approach and the executor generates the code. The savings come from that split.